The `scribe` skill in the partner-built Zoom plugin for Claude states a preference about collecting results from Zoom Scribe batch mode in compliance or quality-assurance (QA) work. For large volumes it favors webhook plus queue ingestion over synchronous polling. The advice appears in the scenario for transcripts generated offline for audits, QA scoring or archival search, and it is tied specifically to high volume.